Signing of JWTs (JSON Web Tokens) takes place on the server side in the iOS design that the partner-built Zoom plugin for Claude recommends for Zoom Video SDK apps. A request reaches the signer in two steps. First, the app's Session Store / Coordinator, which is the layer the UI talks to, makes a call. Second, the component that receives this call hands the request to the Server JWT Signer. That intermediate component is named the Token API.